**How `continue` advances a message thread**

The `continue` shape extends a message thread (beta header `message-threads-2026-08-12`), a conversation kept briefly by the Claude Messages API. Its `messages` hold only what was added after the previous response, and the field points at that response:

```json
"thread": {"type": "continue", "previous_message_id": "<previous response id>"}
```

Always supply the `id` of the most recent response. Threads are append-only, and an `id` that has been continued once cannot be continued a second time.